The tech-debt skill in Anthropic's Engineering plugin calculates the priority of a technical debt item with one formula:

```
Priority = (Impact + Risk) x (6 - Effort)
```

Impact (how much the item slows the team), Risk (what happens if it isn't fixed) and Effort (how hard the fix is) are each scored 1-5. An item with Impact 4, Risk 5 and Effort 2 gets (4 + 5) x (6 - 2) = 36.